To get a summary of a PDF or a text file, a Claude for Government user can hand the file to Claude directly in Claude Desktop and ask for one, since Claude reads files that are attached. On releases earlier than version 4, the user picks Chat rather than Cowork for this. The file is attached with the plus button.